**Giving the Claude Opus 4.8 retry different settings from Claude Fable 5**

A developer using beta server-side fallback (Claude API, Claude Platform on AWS) might allow Claude Fable 5 1024 tokens but let the Claude Opus 4.8 retry after a classifier block use 8192, with thinking disabled:

```json
{
  "model": "claude-fable-5",
  "max_tokens": 1024,
  "fallbacks": [
    { "model": "claude-opus-4-8", "max_tokens": 8192, "thinking": {"type": "disabled"}, "speed": "fast" }
  ],
  "messages": [
    { "role": "user", "content": "Hello, world" }
  ]
}
```

Four fields can change this way: `max_tokens`, `thinking`, `output_config` and `speed`. The last two require the beta headers that their top-level versions require, and the merged result has to be well formed as a direct request to the entry's model. These settings, limited to one attempt, are per-attempt overrides.